**Q: I heard that Citi uses Claude in its developer platform. Is that true, and did they say why?**

It's true according to a customer quote that Anthropic publishes on its Claude Code for Enterprise page. The quote gives three reasons: advanced planning and agentic coding, safety and reliability, and fit with Citi's workloads. It reads in full: "Citi chose to leverage Claude as part of its AI powered Developer Platform because of its advanced planning and agentic coding capabilities, focus on safety and reliability, and compatibility with our workloads."